Which preview flags go out with a request? A site reliability engineer is reviewing a teammate's pull request that looks up an agent's memory container, and he wonders whether the memory flag has to be listed by hand.

It doesn't. The `anthropic_beta_memory_store` data source in the Anthropic Terraform provider, which is in public beta, always sends `agent-memory-2026-07-22` in the `anthropic-beta` header. The data source retrieves a memory store, a named container for agent memories.

Two other inputs can feed the same header. The provider has its own `betas` setting, and the data source has an optional `betas` argument, a list of strings. Values in that argument are sent in addition to `agent-memory-2026-07-22` and the provider's `betas`. The engineer tells his teammate to leave the argument out unless this lookup needs some further header value.